Someone who finds a leaked Console Admin API key could invite themselves as an admin, and deleting the key would not remove them. That becomes possible once a Claude Console organization lets API keys perform sensitive actions, which is also the only way an API key can manage admins through the Admin API. Personal keys and service account keys face a further condition, a linked account that is itself an admin. An admin controls all this through the exception for API keys and should turn it off once nothing needs it.